Company tear sheets, summaries of transactions across an industry and previews of earnings calls can be produced in Claude with one plugin from the Claude Marketplace. That plugin is named S&P Global, and it is described as offering financial data and analytics skills. According to its marketplace entry, further skills are "coming soon".